# Design Note: Repeatable Meeting Prep in the Claude App

**Goal.** Produce a short brief before each important meeting without hunting through separate systems.

**The brief.** With the Microsoft 365 connector enabled, Claude can search email threads, SharePoint documents and OneDrive files for background on a meeting. A useful target is a single page with four parts: decisions attendees expect, questions raised ahead of time, key numbers needed, and topics that require more input. For a board meeting, the search might cover budget discussions, Q3 performance data and questions the board sent in advance.

**Wider sources.** Some background lives in team channels or shared company material. The sidebar project named "Ask [Your Company Name]" handles that case. It is a separate project that an admin creates and links to company-wide sources, so Claude can search team SharePoint documents, company-wide Slack channels, other people's shared files and company knowledge bases from one place.

**Visibility.** What a person gets back from that project is determined by their own permissions in each connected tool. A custom connector configured with a shared credential, an API key for example, is the exception: every user sees what the credential itself can access.

**Repetition.** After the weekly-planning workflow has been refined, it can be created and saved as a Skill. Skills teach Claude to complete a task the same way the user does, which covers searching the right sources, including the right information and styling, and saving in the correct format. With the Skill saved, Claude can carry out the task automatically in any chat.